**Q: Is the MCP finance group talk only, or can it actually build things? I'd like to try out an extension aimed at finance.**

It can go beyond talk. The Financial Services Interest Group (FSIG) in the Model Context Protocol (MCP) community may discuss potential solutions, recommend them, and collaborate with the relevant Working Groups on prototypes, exploratory finance-specific extensions included. The purpose of such prototyping is to test whether an approach is feasible and to clarify what the requirements really are. One limit matters for your plans: FSIG is not the default owner of standards-track deliverables. An extension you explore there is an experiment, and you should not assume that FSIG is the group that would deliver it as a standard.